https://platform.claude.com/docs/en/about-claude/pricing is the address of the Pricing page on Claude Platform, and that page is the full price list for Claude models. It includes batch discounts and prompt caching rates along with the other prices. A developer who wants the exact figure for a cache write, a cache read or a Batch API request looks it up there. The lookup matters for cache reads in particular, because their price depends on the model: Claude Fable 5 charges $1 per million tokens for a cache read, and that number does not carry over to every other Claude model.